**Q: Switching my usage script from an Admin key to an `org:admin` access token. Can I just put the token in a second variable and leave the old one in my shell?**

Remove the old one. When `ANTHROPIC_API_KEY` and `ANTHROPIC_AUTH_TOKEN` are both present, Anthropic's SDK and the `ant` CLI pick the key, so your calls to the Usage and Cost Analytics API (beta) would not use the token. Do this instead:

```bash
unset ANTHROPIC_API_KEY
export ANTHROPIC_AUTH_TOKEN="<your access token>"
```

If part of the script makes direct HTTP requests, swap the header there too. Drop `x-api-key` and send the token as a bearer credential:

```text
authorization: Bearer <your access token>
```